A video platform's assistant has a finished encoding job to report, and the developer isn't sure where the outcome belongs. Sometimes Claude has just asked to look up a thumbnail, and sometimes it has finished replying and is idle.

For async tools on the Claude API, the outcome is a late result, a `tool_result` block that carries the `tool_use_id` of a call first answered as running. Its placement follows Claude's last response:

- If that response contained tool calls, such as the thumbnail lookup, the late result joins the `user` message that answers those calls.
- If that response ended the turn, the late result can make up the entire `user` message. The exception is an empty response, one whose `content` has no blocks, which is handled differently.

Separate rules apply when the last response has a server tool call or an MCP connector call with no result yet.